To name a speaking or translation language for live captions in the Zoom Video SDK for Web, an app passes an enum value. English, Spanish, French, German, Italian, Portuguese, Russian, Chinese, Japanese and Korean are the ten that the Zoom plugin's transcription guide, in Anthropic's knowledge-work-plugins repository, spells out, and it notes that others exist. Each is a member of `LiveTranscriptionLanguage`.

```javascript
import { LiveTranscriptionLanguage } from '@zoom/videosdk';

const transcriptionClient = client.getLiveTranscriptionClient();
await transcriptionClient.setSpeakingLanguage(
  LiveTranscriptionLanguage.English
);
```